**Briefing: the Code w/ Claude 2026 session on AI and patent law**

"Where code meets court: AI at the legal-technical frontier" was a session at Code w/ Claude 2026. Its subject was the use of AI in patent law, and a recording of it can be watched on claude.com.

**The premise.** The session's description opens with two observations about two different kinds of worker. For lawyers, it says, AI saves countless hours of research. For developers, AI helps with reasoning through complex technical systems. These are presented as separate benefits, one legal and one technical.

**The argument.** The description then claims that patent law is unique because it requires both kinds of work at the same time. The legal side means "researching across millions of documents," and the technical side means "comprehending the technical intricacies of novel inventions." The word "simultaneously" carries the argument: the research and the technical understanding are needed together.

**The claimed result.** Two consequences follow from this double demand, according to the description. The first concerns the people who practice patent law, which it calls "a profession undergoing more radical change than any other." The second concerns engineering: the field produces a wealth of engineering problems that sit at the frontier of what large language models (LLMs) make possible. Both statements are the description's own characterization of the field.